**General HTTP errors also apply when registering a federation issuer**

Any method of the Claude API can respond with the API's general HTTP errors, so a client that checks only for an endpoint's own error codes leaves cases unhandled. This holds for the call that makes Anthropic trust an OIDC issuer for workload identity federation in an organization. A client has to expect those general errors in addition to the 403 code `sandbox_egress_restricted` when it calls Create Federation Issuer at `POST /v1/organizations/federation_issuers`.